Zoom Marketplace offers 3 app types, according to the App Types reference in the partner-built Zoom plugin for Claude, which lives in Anthropic's knowledge-work-plugins repository. General App is the flexible type, where a developer configures surfaces (the Zoom products the app interacts with), embeds, OAuth and webhooks. Server-to-Server OAuth handles backend automation and involves no user authorization. Webhook Only receives events and has no API access.